# Design note: embedding Claude Code under managed-only permission rules

An application that embeds Claude Code can supply parent settings. This note describes what such a host can count on when `allowManagedPermissionRulesOnly`, the managed key that limits permission rules from user, project, local and `--settings` files and from `--allowedTools`, is in force.

**Parent settings join the managed tier, in filtered form.** Claude Code discards the host's `allow` rules and its `additionalDirectories`. The host's `deny` and `ask` rules are retained, apart from `Read` and `Edit` rules with a pattern that begins with `!`. A design should never depend on a `!` rule to cut an exception out of the organization's managed rules, since a host can't do that with the key on or off.

**Restrictions given at launch or during the session persist.** Rules passed through `--disallowedTools`, and the running session's own `deny` and `ask` rules, stay in effect. They can only narrow what Claude may do, so they pose no risk of widening the managed grants. They also survive when Claude Code reloads settings partway through a session. Versions before v2.1.257 dropped these command-line and session rules at the first reload, so a host that relies on them across reloads needs v2.1.257 or later.

**Session-only plugins depend on who set the key.** Plugins loaded for one session have ids ending in `@inline`. Their `allowed-tools` frontmatter is ignored when the managed settings themselves set the key (parent settings alone don't count), the version is v2.1.305 or later, and the session is a Code or Cowork session, other than a cloud one, for which the Claude Desktop app itself launches Claude Code. `@inline` plugins outside those Desktop sessions keep the field unless the plugin is named `anthropic-skills`.